The tool runner compaction helper is one of four items that Anthropic's docs do not list for Claude Fable 5.2 or Claude Mythos 5.2 on Amazon Bedrock. The other three are fallback credit, mid-conversation tool changes, and the SDK classes that connect browser use or computer use to your own browser or desktop. With no listing for either model on Bedrock, none of the four should be counted on in code that calls these models there.